**Q: My Claude Code prompt hook needs to see the event data, and the prompt text also mentions a price like $1.00. How do I handle both?**

Put `$ARGUMENTS` wherever you want the event data to appear. In the `prompt` field of a Claude Code prompt hook or agent hook, `$ARGUMENTS` is a placeholder that stands for the hook input JSON, which is the context Claude Code passes to a hook about the event that fired.

For the price, escape the text with a backslash so it is included literally. Writing `\$1.00` in the prompt text renders as `$1.00`. The placeholder and the backslash escape apply equally to both hook types, since prompt and agent hooks share the same `prompt` field.